Stakeholders reading a monthly marketing update first see an executive summary of 3-5 sentences, then a table of key metrics compared month over month and against target. A summary of each channel's performance and the campaign highlights and results follow. After that come an account of what worked and what did not, with hypotheses, then recommendations and priorities for the next month, and finally budget spend against plan. These seven parts make up the monthly marketing report template in the `/performance-report` skill of Anthropic's marketing plugin.